A marketing agency relies on its project tracker's link to Claude for looking up and updating tasks. The vendor has started shipping its own ready-made workflows over the same link, and they clash with the agency's process. The administrator considers removing the tracker entirely.

Removal isn't needed. The link is a connector, and the workflows are MCP skills, which Claude Code loads from Model Context Protocol servers. An organization can restrict the skills of a single connector. The administrator opens that connector in **Organization settings > Connectors** and turns off the **Skills from this connector** switch.

That blocks the connector's skills, including typed commands, where a member sends a skill's command directly. The connector's tools remain available, so task lookups and updates continue. Normal resource reads from the server are still allowed.